A skeptical budget analyst at a software company is handed a slide claiming that the engineering team's AI coding tool pays for itself, and he refuses to sign off until he can see the arithmetic. The Claude Code value tab in the Claude Enterprise admin console lets him look at it.

Announced by Anthropic on July 2, 2026, the tab summarizes usage and cost data to help admins understand the value of Claude Code at a glance. It estimates three things: productivity lift, cost per commit and annual value. These are estimates, and the method is open to inspection, since every formula is visible in the tab. The inputs are adjustable too. Sitting with the company's admin, the analyst can read how each figure is calculated and change any input he disagrees with.